Claude Haiku 5.5 is the sole Claude Haiku model listed for effort, the parameter that controls how many tokens go into a response. It is present in the Messages API list of every cloud platform, including the two shortest, Amazon Bedrock and Microsoft Foundry (hosted on Azure). It also appears wherever a cloud platform lists Managed Agents: Amazon Bedrock, Claude Platform on AWS and Claude Models on Google Cloud (Anthropic managed).